The `container` field can be present in a Claude API response that stops with `pause_turn`, the stop reason for a paused server-side tool loop. It is included, for example, when the code execution tool is in use. Send the container's ID back in the continuation request. A continuation without the ID runs in a new container, and files from earlier in the turn are lost.